**A message refused because the name changed hands**

Amara, a site reliability engineer, had a background helper named `log-watcher` in Claude Code. Claude had messaged it earlier, then spawned a new helper that reused the name. The next message to `log-watcher` failed with an error, and she suspected a fault.

This is a safeguard in `SendMessage`, the tool Claude uses to message or resume subagents (assistants with their own context windows). It checks that a name still refers to the same agent it reached earlier in the conversation. When a newer agent has taken the name, such as a re-spawned background agent, Claude Code refuses the send so the message isn't delivered to the wrong agent. The error reports which agent the name now reaches, which lets Claude retarget.

The check is scoped to the current conversation, and it resets on `/clear`.